At the end of each week, Ahmed tallies what automated pull request reviews cost his edtech company and messages the developers when the total looks high. He would rather have a ceiling in place than keep a spreadsheet.

Code Review for Claude Code supports a monthly spend cap. To set it, Ahmed goes to **Organization settings > Usage** at https://claude.ai/admin-settings/usage and configures the limit for the Claude Code Review service.

A cap is useful because Code Review, which analyzes GitHub pull requests and posts inline comments, is billed by token usage. Reviews average $15–25 each and are paid through usage credits, separately from the plan's included usage. The feature is available on Team and Enterprise plans, and organizations with zero data retention enabled don't have access to it.